Who fills out and signs the unanticipated problem report forms, and when each event reaches regulators and oversight bodies such as a data and safety monitoring board (DSMB), safety monitoring committee or independent safety monitor, are details meant for a manual of procedures (MOP) or standard operating procedure (SOP). The timing should appear both as a description and as a flow chart. This instruction comes from Section 8.4.2 of the NIH/FDA clinical trial protocol template included with the clinical-trial-protocol skill in Anthropic's anthropics/healthcare repository.